**Moving an agent's advisor setup to Anthropic-managed Google Cloud**

Suppose a coding agent on the Claude API gets guidance from a stronger model through the `advisor` setting in a Managed Agents `multiagent` block, and the team wants the same pattern on Google Cloud. That route is not listed for Claude Models on Google Cloud (Anthropic managed). The listed way for the working model (the executor) to consult a more capable advisor model on that platform is the Messages API, using the advisor tool, type `advisor_20260301`, which has beta status.